# How tool failures reach Claude in the Claude Agent SDK

A custom tool in the Claude Agent SDK is a function of your own that Claude can call during a conversation. You define it with `@tool` in Python or `tool()` in TypeScript, and it runs inside the SDK's in-process MCP server. The code that does the work is called the handler, and handlers sometimes fail: an API is down, a response isn't valid JSON, a record is missing.

Such a failure does not end the agent loop. The in-process MCP server catches any exception that escapes a handler and turns it into an error result. The query keeps going whichever way the handler reports the problem, so the choice of reporting style decides only what text Claude gets to read.

There are two styles. If the handler lets an exception go uncaught, the server builds an error result out of the raw exception message, with nothing added to it. Claude sees that bare string, and the loop moves on. If the handler catches the problem itself, it can return a result flagged with `isError: true` in TypeScript or `"is_error": True` in Python. Claude then reads wording that you wrote, which can say which request failed or suggest what to try next. The flag also labels the result as a failed call, so it isn't presented as strange-looking data.

Claude's options are the same after either kind of error result: it can retry the call, switch to a different tool, or explain the failure. Catch errors in the handler whenever the raw exception message alone gives Claude too little to act on.